A quality manager at a small machine shop has spent a session answering questions about shifts, materials and standards. She wants to see everything gathered in one place before anything is saved, and she wants a readable record afterward.

The `onboarding` skill in the Claude for Manufacturing plugin, from the anthropics/claude-plugins-official repository, handles this in Step 11. It tells Claude to show the full profile, write it on approval, and render the config profile page. The profile is the `## Plant context` memory block, which every skill in the plugin reads by matching its heading. The config profile page is an HTML rendering of that block, kept as the plant's own readable record and regenerated rather than hand-edited.

Claude does not choose the layout. The format and the field names are fixed by the file `reference/config-profile.md`.